**How long caps and admin changes stay in the Claude apps gateway database**

Changes made through the Claude apps gateway's Admin API leave a trail that is kept for 365 days by default. An operator adjusts that period with `admin.audit_retention_days`, and the records sit in the `admin_audit` table of the gateway's PostgreSQL database. Configured spend caps and pooled budgets follow another rule, because they have no time-based retention and go away when someone deletes them via the API. Their table is `spend_limits`.